**We want to try running the Claude Managed Agents service in our own data center. Where do I get the software?**

Ask your Anthropic account team, who handle requests for access to the self-hosted Claude Managed Agents download. This is the option where you run both the service and the sandboxes on your own infrastructure, either a cloud account or an on-premise data center.

Your company may have access already. If you belong to a Claude Console organization that does, sign in at https://platform.claude.com and switch to that organization. Prior use of the Anthropic-hosted service isn't required before you start.